**Who keeps the conversation? A short lesson on message threads**

On the Claude Messages API, a message thread (beta, `message-threads-2026-08-12`) lets the server hold a conversation briefly so that later requests carry only new messages. That storage is best-effort: a thread expires 5 minutes after its last request, and no API reads one back. Python code that sends the `thread` field itself, without the SDK's thread helper, therefore has exactly one place to rebuild a conversation from, which is its own list:

```python
from anthropic.types.beta import BetaMessage, BetaMessageParam

history: list[BetaMessageParam] = []
```

When a thread can't be continued, the code replays. A replay does not repair the old thread. It opens a new one with the same call that served the first turn (`SYSTEM` is the system prompt):

```python
reply = client.beta.messages.create(
    model="claude-opus-5-6", max_tokens=16000,
    cache_control={"type": "ephemeral"},
    system=SYSTEM,
    messages=history + new_messages,
    thread={"type": "create"},
    betas=["message-threads-2026-08-12"],
)
```

Unless this reply is a refusal, its `id` is the one that the next turn continues from.

Because replays send `history` verbatim, the moment of writing to it matters. Three statements run after a turn has succeeded and was not refused, and never earlier:

```python
history.extend(new_messages)
history.append({"role": "assistant", "content": reply.content})
previous_id = reply.id
```

A turn that raised an exception leaves no trace in the list, so no later replay resends it by accident.

All of this belongs inside one function, `send(new_messages: list[BetaMessageParam]) -> BetaMessage`, which picks among create, continue, replay and an unthreaded fallback. Its callers know nothing about ids or history. They hand over the new turn, as in `send([{"role": "user", "content": "How long does standard shipping take?"}])`, and receive the reply.